**Finding the right file in an Agent SDK workshop breakout**

To change an agent's components or system prompt in a breakout of Anthropic's Agent SDK workshop, edit `config.py`. For the scenario, test prompts and ideas to try, open the breakout's `README.md`. The mock JSON behind the tools sits in `data/`. Leave the entry point alone, which is `run.py`. These four items appear in each breakout under `02-breakouts`, and the common framework that all of them rely on is in `_shared/`.